A network engineer named Tomás is reviewing logs from an internal C# tool after a teammate updated its dependencies in late October 2026. The tool uses Anthropic's SDK through Google Cloud, and Tomás has been asked whether any of the updates changed which addresses the tool sends its requests to.

One update is relevant. Version 0.3.0 of Anthropic.GoogleCloud, the Google Cloud package of the Anthropic C# SDK, came out on 2026-10-20 and switched the Google Cloud integration to use the v1 endpoints. An endpoint is an address in an API that receives requests. Tomás checks which version of the package the tool referenced before and after the update. If it went from 0.2.0, released on 2026-10-14, to 0.3.0, then the update crossed the release in which the package moved to the v1 endpoints.